Modernizing legacy systems, building agents that handle complex workflows, and lowering the cost of G&A (general and administrative) tasks are the three kinds of help that Anthropic says Claude gives to payers in healthcare. According to Anthropic, the AI behind this help is aligned with the payer organization's values and its compliance requirements. These claims appear on Anthropic's healthcare administration contact-sales page, found at claude.com/contact-sales/healthcare-administration.